Some questions can only be answered by working methodically through many sources, a job that costs hours or even days when done by hand. Claude, the AI assistant from Anthropic, can take on this kind of systematic, multi-source investigation. The feature that does it is named Research, and it fits needs that call for that depth of investigation.